**`computer_toolset_20260801` in the Anthropic TypeScript SDK**

`computer_toolset_20260801` is the computer toolset: one entry in a request's `tools[]` array that gives the model a whole family of desktop tools, among them `screenshot`, `left_click` and `type`. In the SDK's identifiers, these individual tools are called members. No desktop driver comes with the TypeScript SDK. To use the toolset, you write a subclass of `BetaAbstractComputerToolset20260801`, from the SDK's beta helpers, and implement the tools that your own backend supports.

```ts
import { BetaAbstractComputerToolset20260801 } from '@anthropic-ai/sdk/helpers/beta/toolsets';
```